**Q: My understanding is that the consolidated dataset in the claude-for-manufacturing plugin comes out as an Excel workbook, but Excel isn't really the binding part. Correct?**

Correct. The dataset is one queryable working file, and its v1 format is an Excel workbook with one tab per entity. The writer that produces the file is swappable; the contract is the shape, meaning the defined tabs and columns. One rule applies to that shape: if the `data-consolidate` skill pulled a record type, that type has its own tab. The contract gives the reason from experience: "A pulled input with no tab is how inventory went missing the first time this file was written."